**Q: I pasted in Anthropic's suggested coding prompt for the advisor tool, but my agent still fills out its task checklist first. Doesn't that prompt handle ordering?**

Only partly. The suggested system prompt for the advisor tool (`advisor_20260301`, beta) reinforces calling the advisor early, but it doesn't name your planner-like tools. You add that sentence yourself.

The goal is for the executor, the model doing the task, to consult the stronger advisor model before it touches a planner such as a todo list tool, so that the advisor's plan funnels into the list. Point the sentence at whichever planners your agent exposes. For a custom tool called `update_checklist`, you might write:

```text
Call advisor before using update_checklist, and build the checklist from the advisor's plan.
```